**Q: My Zoom app only needs to fetch a user's record. Is there a narrower scope than the general user one?**

Among Zoom's classic OAuth scopes, `user_info:read` fits that case. The scopes reference in the Zoom plugin for Claude, kept in anthropics/knowledge-work-plugins, describes it as "View user info" and associates it with a single API, Get a user.

Get a user is also listed under broader scopes. `user_profile` has it as one of five APIs, `user:read` as one of 15, and `user:write` as one of 31. Of these, `user_info:read` is the one whose list contains nothing else. The name has an underscore in `user_info`, followed by `:read`.